`CLAUDE_CODE_EVEN_MORE_DANGEROUSLY_SKIP_PERMISSIONS` (Claude Code v2.1.311 or later, for isolated environments you can afford to lose) can be active even when you see no startup notice about it. An Agent SDK app that doesn't pass the `stderr` option gets no line, yet critical-path `rm` and `rmdir` commands can still run with no prompt. In other cases of a missing line, check that you set the variable in the launch environment, that the session can enter `bypassPermissions` mode, and that `claude` isn't running inside another session. Some sessions start without the variable.